**Placement guide: which part of a Claude Opus 5.6 request carries each instruction**

Prompts that adjust Claude Opus 5.6 on the Claude API don't all go in the same place. Four cases show the range.

**System prompt.** List formatting is a standing rule. Claude Opus 5.6 can leave a quote or code block unindented at the end of a bullet, which cuts the list in two. Anthropic observed this most in messages written through a tool, and its testing showed no more splitting after this addition:

```text
When a quote or code block belongs to a bullet, indent it under that bullet so the list stays one list.
```

**The `user` message that requests the work.** Artifacts, webpages and 3D scenes come out simple unless more is requested. Adding `Make visuals look better.` improved most visuals in testing, particularly illustrations and graphics, at about 15–40 percent more output tokens and considerably longer request times.

**A `user` message after a stopped response.** Told that a safety classifier stopped it, Claude Opus 5.6 might call the refusal mistaken and leave users doubting it. A note reduces this. It says that a classifier, not a tool or API error, stopped the response, that the rest was withheld and unfinished tool calls didn't run, that the content must not be produced again in any wording, that the stop is to be assumed right, and that the person should hear that an automated safety check stopped the response, with no guess at the reason. Error `tool_result` blocks come first, one for each call that didn't run. If none of the response was kept, the note becomes a `text` block ending the last `user` message.

**No prompt change.** Time estimates for a single task or a roadmap only need asking. They are rough and usually assume that the model does the work, so state it when people will.